`cli_project.zip`, the starter version of the MCP chatbot in the Claude Academy course "Claude with Google Cloud's Vertex AI", already includes basic chat functionality with Claude. It is the base that later lessons build on. Those lessons add MCP server capabilities, meaning tools exposed to Claude, along with document management features, and the result is a fully functional document-aware chatbot that runs on the command line.